**Q: Can an admin display custom text near the message box in Claude Desktop? I have a small script in my home folder that prints what I want.**

In third-party (3P) deployments, yes, but the script has to meet location rules. Claude Desktop v4.4212.0 (2026-10-29) added the 3P setting `sessionStatusLine`. It shows one line of text above the message box in Cowork, Chat and Code, and a program that the app runs prints that line.

On macOS and Linux, the program and every folder above it must be writable only by root, so a folder your own account can write to doesn't qualify. On Windows, the program must be in Program Files on the system drive. Move the script to a qualifying location before you use it.